**Two skills called `code-review`**

If a host is connected to two MCP servers and each offers a skill named `code-review`, the second one cannot be allowed to take the place of the first unnoticed. Blocking that kind of silent substitution is mandatory for hosts. The requirement belongs to the security considerations of the MCP Skills extension, whose identifier is `io.modelcontextprotocol/skills`.